An explicit cache breakpoint is a `cache_control` field placed directly on an individual content block in a Claude Messages API request. The marked block sets where the cached prompt prefix ends, which gives fine-grained control over exactly what gets cached. The alternative, automatic caching, uses a single top-level `cache_control` field and lets the system put the breakpoint on the last cacheable block. Explicit breakpoints are the option to pick when that choice should belong to the developer.